Adaptive thinking, when enabled on Claude Opus 4.8, triggered reasoning only when a turn needed it. This behavior was part of the model's May 28, 2026 launch. The result was a reduction in wasted thinking tokens relative to Claude Opus 4.7. The comparison holds with both models at the same effort level, and it describes requests that have adaptive thinking turned on.